**Exercise with solution: one cache marker for a tool-using Claude Opus 5.6 assistant in Go**

**Task.** A Go program calls Claude Opus 5.6 through the Claude API. Each request has tool definitions and a system prompt in two blocks, house rules followed by a long style guide. Users return about every twenty minutes. Add prompt caching that covers the tools and the system prompt with a single marker, choose a suitable TTL (time to live), and print evidence of hits.

**Solution.**

```go
params := anthropic.MessageNewParams{
    Model:     "claude-opus-5-6",
    MaxTokens: 16000,
    System: []anthropic.TextBlockParam{
        {Text: houseRules},
        {
            Text:         styleGuide,
            CacheControl: anthropic.CacheControlEphemeralParam{TTL: anthropic.CacheControlEphemeralTTLTTL1h},
        },
    },
    Messages: history, // tool definitions omitted from this listing
}
resp, err := client.Messages.New(ctx, params)
if err != nil {
    log.Fatal(err)
}
fmt.Println(resp.Usage.CacheCreationInputTokens, resp.Usage.CacheReadInputTokens)
```

**Why the second block?** `System` is a slice of `anthropic.TextBlockParam`, and `CacheControl` on its last block caches the tools and the system prompt together. The style guide comes last, so it receives the marker.

**Why the struct literal?** `anthropic.NewCacheControlEphemeralParam()` gives the default TTL of 5 minutes, shorter than the twenty-minute gap between visits. Setting `TTL` to `anthropic.CacheControlEphemeralTTLTTL1h` extends it to 1 hour.

**What is the evidence?** The Go SDK reports caching in the response's usage object, and the two printed fields, `CacheCreationInputTokens` and `CacheReadInputTokens`, are the ones used to verify hits.